# Exercise: explain a Claude API request log

You inherit a product-catalog service and find this log of its calls to the Claude API. Work out what each line accomplishes, then check your answers.

```text
1  GET  /v1/models
2  POST /v1/files
3  POST /v1/skills
4  POST /v1/messages/count_tokens
5  POST /v1/messages
6  POST /v1/messages/batches
```

## Answers

1. **Models API.** The service asks for the list of available Claude models and their details.
2. **Files API.** This API uploads and manages files for use across multiple API calls. It also has a `GET /v1/files` endpoint.
3. **Skills API.** Custom agent skills are created and managed here, through `POST /v1/skills` and `GET /v1/skills`.
4. **Token Counting API.** The service measures a message's tokens before sending it, a step that helps manage costs and rate limits.
5. **Messages API.** This call sends messages to Claude for a conversational interaction.
6. **Message Batches API.** A large volume of Messages requests is handed over for asynchronous processing with a 50 percent cost reduction.

## Follow-up question

The service has thousands of product descriptions to rewrite, and nobody is waiting on any individual answer. Should that work use line 5 or line 6?

Line 6 fits. The job is high in volume and can be processed asynchronously, so the Message Batches API applies and its 50 percent cost reduction comes with it. Line 5 suits a shopper's live conversation with Claude.